A buyout fund has just completed its purchase of a logistics business, and the operating partner now has to plan the first few months, watch whether the numbers stay on track, and judge how prepared the business is to adopt AI.

For portfolio operations, the private-equity plugin in Anthropic's Claude for Financial Services offers three skills with slash commands. The value-creation-plan skill, started with `/value-creation`, produces post-close 100-day plans and EBITDA bridges (EBITDA is earnings before interest, taxes, depreciation and amortization). The portfolio-monitoring skill, started with `/portfolio`, tracks portfolio company KPIs (key performance indicators) and variances. The ai-readiness skill, started with `/ai-readiness`, assesses a portfolio company's AI readiness.

Only the last command matches its skill's name exactly, so he types `/value-creation` and `/portfolio` in their shortened forms.